The Code of Conduct in the anthropics/anthropic-sdk-rust GitHub repository, home of the Anthropic SDK for Rust, opens with a part titled "Our commitment." In it the project commits to providing a welcoming and respectful environment for everyone who participates. That commitment holds regardless of age, body size, disability, ethnicity, gender identity and expression, level of experience, nationality, personal appearance, race, religion, or sexual identity and orientation.